# Code review: tool error handling in a Claude Messages API weather agent

**Submitted tool definition** (sent in the request's `tools` parameter):

```json
{
  "name": "get_weather",
  "description": "Weather",
  "input_schema": {
    "type": "object",
    "properties": { "location": { "type": "string" } },
    "required": ["location"]
  }
}
```

The author reports that some calls arrive without `location`, and that the agent ends the conversation whenever validation fails or the weather service is down.

**Comment 1: expand the description.** When Claude produces an invalid tool call, the usual cause is that it lacked enough information about the tool. One word tells it almost nothing. While the agent is in development, write a fuller `description` covering what the tool does, when to use it and what each parameter means.

**Comment 2: consider strict tool use.** Adding `"strict": true` to the tool definition makes every completed call conform to the tool's `input_schema`, the JSON Schema for its parameters.

**Comment 3: answer bad calls.** If validation spots a missing required parameter, send back a `tool_result` block that names the problem and sets `"is_error": true`. Claude can then reissue the call with the mistake fixed. For example:

```json
{
  "role": "user",
  "content": [
    {
      "type": "tool_result",
      "tool_use_id": "toolu_01A09q90qw90lq917835lq9",
      "content": "Missing required parameter: location",
      "is_error": true
    }
  ]
}
```

**Comment 4: report runtime failures the same way.** When the tool throws while running, catch the exception and return its message in a `user` turn, again flagged `"is_error": true`. A string such as `ConnectionError: the weather service API is not available (HTTP 500)` goes in the `content` field of the `tool_result`.